`BASH_MAX_OUTPUT_LENGTH` changes the threshold at which Claude Code stops putting a command's full output into the conversation. Past 30,000 characters, Claude Code writes the output to a file and adds only a short preview and the file's path. Anything below the limit is appended whole. A test runner that prints 400 passing tests one line at a time stays under it, so those 400 lines become part of every remaining turn of the session.